**Does the log depend on being checked?**

Skipping verification has no effect on the record: Anthropic goes on maintaining your organization's log of Access Transparency events even if nobody inspects it. Running the checks gives you independent confirmation. If an auditor is to do the checking, give them a sample of events and an API key carrying the Activity Feed scope, and they use the steps you would use. This optional process is verification of the transparency log, a beta part of Access Transparency.